An Agent Skill that refers to its files as `scripts\helper.py` or `reference\guide.md` produces errors on Unix systems. Writing `scripts/helper.py` and `reference/guide.md` avoids the problem, since that form works on every platform. The rule has no exception for authors who work on Windows: they use forward slashes too. The portable form is called a Unix-style path, and the backslash form to avoid is the Windows-style path.